**Requested scopes** has an extra constraint when a Claude Enterprise MCP tunnel connector pairs **Tunnel OAuth configuration** (OAuth URLs stored on the connector) with dynamic client registration. Claude registers the scopes named in the MCP server's `401` response. When that response names none, Claude registers the ones in `scopes_supported` of the MCP server's protected-resource document. Each scope in the field has to appear in the registered set. If one doesn't, use your own OAuth client.